To let members of a Claude for Government organization sign in to an application like Claude Code, Claude Desktop, or Claude for Microsoft 365, the organization owner turns on that product's switch. This works unless the tenant administrator has turned the product off tenant-wide. In the organization setup wizard, these switches are found on the step named **Products**.